The three-number comparison judges whether an eval can resolve a change to a Claude API prompt, model or configuration. Its numbers are the noise floor (the half-width of the paired-difference 95% confidence interval on the target metric), the headroom (ceiling minus baseline) and the smallest improvement the team would actually ship on. The noise floor has to stay within both of the others. If it exceeds either one, the eval cannot resolve the effect, and that should be stated plainly, with the numbers, right away.